Token counts serve as the cost alarm on a dashboard that a weather-alert service built for its coding agent. When the team tested Claude Sonnet 5 against Claude Sonnet 4.6, the alarm fired because tokens per task had climbed, and someone proposed rolling back.

The dashboard watches the wrong quantity. In Anthropic's SWE-bench Pro upgrade measurements, counted over 478 problems at shipped defaults, Claude Sonnet 5 did use extra tokens per task compared with Claude Sonnet 4.6. It still saved money, because its lower per-token price more than offsets those extra tokens.

The fix is to multiply each model's token usage by that model's own prices and report cost per solved task. The measured result rests on two Sonnet 5 runs and one Sonnet 4.6 run from August 2026, so the team should confirm it on its own tasks before deciding.